**A deployed connector that never appeared**

Overnight, Helen pushed a new ticketing connector to her company's laptops through MDM. By morning, nobody saw it in their connector list in Claude Desktop on 3P, and the app reported a configuration error.

Helen deployed a managed MCP server: a remote (HTTP or SSE) or local (stdio) connector that appears automatically for users and that they can't remove. When one is missing and the app reports a configuration error, she should check that its entry in the `managedMcpServers` key has a `transport` field. Every entry needs one, apart from an entry for a built-in server, meaning one that ships inside the app, such as Microsoft 365, web search or GitHub.

Her entry had only `name`, `url` and `oauth`. The corrected entry is:

```json
[
  {
    "name": "ticketing",
    "transport": "http",
    "url": "https://tickets.example.corp/mcp",
    "oauth": true
  }
]
```